**Can I assume every `role: "assistant"` message in a Compliance API local session transcript is something Claude verifiably wrote?**

No; check `provenance` first. A `null` value marks verified content captured by the Claude API. If `provenance.type` is `client_asserted`, the client supplied that assistant message as conversation history and it could not be matched to a captured response, so its authorship is not verified.

Some records come from neither the user nor a model. `synthetic_marker` labels records generated by the endpoint itself, such as the `[system prompt content not shown]` stand-in for the system prompt. Both kinds start with a bracketed explanatory `text` block flagged `truncated: true` and have a `null` `model`. These transcripts are available to Claude Enterprise organizations only.